**`server_unsupported` and `server_unavailable_disabled`**

These two `no_verdict` reasons in the Claude Desktop diagnostic report point at the model provider behind an LLM gateway. `server_unsupported` means that the provider doesn't run the Auto mode review for this model or key. `server_unavailable_disabled` means that the provider has turned the review off. The remedy is the same for both: use a provider and model that run the review. If Claude Code's built-in safety check hasn't ended yet, you can instead turn off **Server-side Auto mode checks** for now. That check ends on February 16, 2027.